**Claude plus ElevenLabs in Python: one client object or two?**

Two, one for each service. In the Claude Cookbook notebook "Low latency voice assistant with ElevenLabs", the Anthropic client sends text to Claude, and a separate ElevenLabs client handles both transcription and speech synthesis. Each takes its own key, and the ElevenLabs client is also given `base_url="https://api.elevenlabs.io"`:

```python
import os
import anthropic
import elevenlabs

ANTHROPIC_API_KEY = os.getenv("ANTHROPIC_API_KEY")
ELEVENLABS_API_KEY = os.getenv("ELEVENLABS_API_KEY")

anthropic_client = anthropic.Anthropic(api_key=ANTHROPIC_API_KEY)
elevenlabs_client = elevenlabs.ElevenLabs(
    api_key=ELEVENLABS_API_KEY, base_url="https://api.elevenlabs.io"
)
```

Requests to Claude then go through `anthropic_client.messages`, while audio work goes through `elevenlabs_client.speech_to_text` and `elevenlabs_client.text_to_speech`.